**Q: What did the `tools/call` request definition look like in MCP before SEP-1319?**

It used the inline style, in which the RPC method definition holds the full structure of its parameters. SEP-1319, the Model Context Protocol (MCP) proposal created on 2025-08-08, shows this TypeScript as the approach it replaces:

```ts
export interface CallToolRequest extends Request {
  method: "tools/call";
  params: {
    name: string;
    arguments?: { [key: string]: unknown };
  };
}
```

Here the `name` string and the optional `arguments` object are declared directly inside `params`, so the payload has no named definition of its own. SEP-1319, now Final, moves that structure into a standalone schema that the method definition references.